A cleared message, in the Claude Messages API, is a turn-scoped system message (`role: "system"`, `clear_at: "next_user_message"`) that now has a user message somewhere after it. It keeps its slot in the `messages` array, yet the model receives none of its text and it costs no input tokens. This holds for the first request containing the later user message and for all requests afterward. Turn-scoped messages are in beta under the `mid-conversation-system-clear-at-2026-08-21` header.